**Briefing: the Meridian AI plugin for Claude**

Meridian AI appears among the plugins in the Claude marketplace, at claude.com/marketplace/plugins/meridian-ai. Its one-line summary reads "Query your deals, companies, documents, and more." The listing page carries an "Add to Claude" link, which opens in a new tab.

*What it gives access to.* According to the listing, the plugin lets a user reach Meridian data directly from Claude. Five kinds of material are named as things a user can query:

- deal history
- IC decisions
- relationships
- documents
- reports

*What it removes.* Two manual steps are named as unnecessary: spreadsheet exports and copy/pasting context. By the listing's account, a user does not need to export Meridian records to a spreadsheet or paste them into the conversation before asking Claude about them, because the data is accessed from Claude itself.

*What it says about security.* The listing addresses this in a single sentence: "Your firm’s data security and granular privacy settings remain intact." This statement is the listing's own claim about accessing Meridian data from Claude. It names two things that stay in place, the firm's data security and the firm's granular privacy settings.